**What "Limit of 2 certificates reached" asks of an Owner**

"Limit of 2 certificates reached" appears to an Owner in claude.ai for a Claude Enterprise MCP tunnel. The fix is to revoke an unused certificate, together with the person who runs the tunnel stack. Choose carefully: once a CA (certificate authority) is revoked, requests fail immediately on any install that still uses it, and they keep failing until an Owner adds the CA again or you replace it.